An application developer calling the Claude API from Rust wants to know exactly which failure a rejected request hit, and wants the same information no matter what kind of error came back.

The Claude SDKs' shared rules, written in the CLAUDE.md of anthropics/anthropic-sdk-rust, describe what is available. An API error body has `error.type`, `error.message` and `error.details`, and `error.details.error_code` names the specific failure. Every SDK error for an API response exposes all four, whichever class it is.

To identify the specific failure, the developer reads `error.details.error_code`. The same file tells contributors never to tell failures apart by matching the text of an error, because that text changes without notice. Contributors working on error handling keep all four values exposed on every error for an API response.